Code copied between teams keeps tripping over field names at a podcast hosting company, where the Java, PHP, C# and Ruby groups each inspect the rules for which sites Claude can reach.

Those rules are domain entries in the Claude Tag API, a beta for Claude Enterprise organizations only, and the SDKs spell several fields differently from the JSON names:

| JSON field | SDK spelling |
| --- | --- |
| `match` | Rust `request_match`; C# and Go `Match` |
| `methods` | Ruby `http_methods`; C# and Go `Methods` |
| `read_only` | Java and PHP `readOnly`; C# and Go `ReadOnly` |
| `bundle_id` | Java `bundleId`; PHP `bundleID`; C# and Go `BundleID` |

Capitalization alone separates some of them: Java writes `bundleId`, while PHP writes `bundleID`. Ruby's `http_methods` and Rust's `request_match` add a word, so changing the case of the JSON name won't produce them.